Knowing what you want and making sense of what comes back is the barrier to building, not technical skill, according to Jamf software engineer Nick Benyo. He told Anthropic that staff across Jamf were blending data, analyzing it and building bespoke dashboards in minutes, work that once needed a BI tool or help from an engineer. They did so without lessons in writing skills or explanations of MCP servers. What surprised him most was that engineers were not the group behind the widest use of the product, Claude Cowork.